# Five misconceptions about `refresh_connection()` in Linked billing

Linked billing gives each linked customer an OAuth access token that bills only them. It belongs to Claude Platform OAuth, a beta service. Anthropic's Python sample `refresh_connection()` renews that token and uses a stored `on_hold` flag to stop a refresh token from being resent.

**"Any exception means try again."** The exception type decides. `httpx2.HTTPStatusError` signals a refusal that keeps the refresh token, and `httpx2.ConnectError` or `httpx2.ConnectTimeout` means the first request never connected. `RefreshOnHoldError` means the token must not go out again, because resending can end the link. Success returns `(access_token, expires_at)`.

**"`force=True` clears a stuck connection."** It only skips the early return that applies when more than 600 seconds remain. The hold check runs right after the tokens load, ahead of that test.

**"More retries make it sturdier."** The sample stops at two sends of the same request, and drops the second once over 4 seconds have passed. A first request that hits the 10-second read timeout is never repeated. A late retry ends the customer's link.

**"A `429` always leaves me free to wait and resend."** That holds for the first request. On the second request after a lost refresh, only `200` passes. A `429`, a `503` refusal, `invalid_grant` or even a connect failure raises `RefreshOnHoldError` there, with `hold_reason` still `"lost"`.

**"`RefreshOnHoldError` means the tokens are gone."** Look at `new_tokens`. When it is set, the refresh worked and five writes to your secret store failed, with waits of 1, 2, 4 and 8 seconds between them. Store those tokens and do not refresh:

```python
try:
    token, expires_at = refresh_connection(connection_id)
except RefreshOnHoldError as error:
    if error.new_tokens is None:
        raise
    save_tokens(connection_id, error.new_tokens)
```